**From messy tool input to a clean prompt list**

These inputs to the custom Workflow fan-out tool show what Anthropic's orchestration mode example (Claude API, Python, `claude-opus-5-6`) tolerates:

```python
normalize_subtasks('["check tests", "check docs"]')  # ["check tests", "check docs"]
normalize_subtasks("check tests\ncheck docs")        # ["check tests", "check docs"]
normalize_subtasks("check tests")                    # ["check tests"]
normalize_subtasks(["check tests", 7, "  "])         # ["check tests"]
normalize_subtasks({"task": "check tests"})          # []
```

An array encoded as a JSON string is decoded, plain lines become separate tasks, and single-line text that is invalid JSON counts as one task. The number and the whitespace-only entry vanish. A value that never becomes a list produces nothing. All of it is the job of `normalize_subtasks`.